**How long should I back off after hitting a Claude API rate limit?**

*I've integrated plenty of APIs and normally hardcode a pause before retrying. Is there a better signal here?*

Yes, the response tells you. When the Claude API rejects a request with a 429 rate limit error, it includes a `retry-after` header that indicates how long to wait. Have your client read that header and use it to time the retry in place of a pause you picked yourself. The 429 appears when you exceed any of the three rate limits, which are requests per minute, input tokens per minute, and output tokens per minute. The error itself describes which of those limits you went over.